**Q: String or object for `fallback_credit_token`? Does wrapping it change anything?**

The beta Claude Messages API accepts both for this retry token from a refusal's `stop_details`. The bare string always works. The object form has a `token` of 1 to 2048 characters and an optional `mode`, and it requires the header `anthropic-beta: fallback-credit-2026-07-01`; without that header, only the bare string is accepted. Wrapping alone changes nothing, because the bare string and an object without `mode` both select `strict`, where a failing redemption is a 400. These two are equivalent:

```json
{"fallback_credit_token": "<token>"}
```

```json
{"fallback_credit_token": {"token": "<token>"}}
```

The object is useful when you want `"mode": "best_effort"`.